Yesterday's run of a greenhouse climate bot clicked the wrong slider, and the developer wants to replay what Claude saw. They look for a place where Anthropic might keep the screen captures.

The captures aren't stored by Anthropic. Claude Platform's computer use tool is a client-side tool, so screenshots and files are captured and stored in the developer's environment. When Claude requests the `screenshot` member of the `computer_toolset_20260801` toolset, the greenhouse application takes the picture and sends it back as the call's result. For replays, the application should save its own copy of each image at that moment.

The tool is also eligible for ZDR (zero data retention). That eligibility has a condition: restrictions apply to the models that Anthropic designates as Covered Models, so anyone relying on ZDR should check whether the chosen model is one of them.